Users of a study-abroad portal often ask for flights before they know whether family will come along. The developer wants exact argument types but has held back, assuming that tighter validation would force a passenger count into every call.

Strict tool use on the Claude API doesn't demand that. A tool with `"strict": True` has its inputs follow `input_schema`, and properties left out of `required` remain optional. This Python tool definition, usable with `claude-opus-5-6`, declares three properties and requires two:

```python
{
    "name": "search_flights",
    "strict": True,
    "input_schema": {
        "type": "object",
        "properties": {
            "destination": {"type": "string"},
            "departure_date": {"type": "string", "format": "date"},
            "passengers": {
                "type": "integer",
                "enum": [1, 2, 3, 4, 5, 6, 7, 8, 9, 10],
            },
        },
        "required": ["destination", "departure_date"],
        "additionalProperties": False,
    },
}
```

When the stop reason is `tool_use`, `destination` and `departure_date` are present, while `passengers` may be absent. The portal's function has to handle that absence.